Sometimes a Rust application needs both the live events of a Claude response and the whole message at the end, for example to print text as it comes and then report the output token count. The Claude API Rust SDK can assemble that message while it streams. To turn this on, chain `accumulate()` between `create_stream(params)` and `.await`.

```rust
let mut stream = client.messages().create_stream(params).accumulate().await?;
while let Some(event) = stream.try_next().await? {
    if let Some(text) = event.text_delta() {
        print!("{text}");
    }
}
let message = stream.final_message().await?;
println!("\n{} output tokens", message.usage.output_tokens);
```